Rafael has defined a Claude Code subagent called `reviewer`. On release days he queues many pull request reviews and keeps typing its name in front of each prompt, sometimes forgetting.

The `--agent` flag of `claude agents` fits this. That command opens agent view, the research preview for dispatching background sessions. The flag sets the subagent used whenever a dispatch prompt doesn't name one, either with `@name` or as the first word:

```bash
claude agents --agent reviewer
```

Without the flag, agent view uses the `agent` setting if one is set, and otherwise the built-in catch-all `claude` agent. Naming a subagent in the dispatch input overrides both the flag and that default. If Rafael also has a subagent called `tester`, mentioning `@tester` in one prompt sends that task to it, while his unnamed prompts still go to `reviewer`.